Which identifier tells Claude's Rate Limits API what group a workspace limit change is for? It can be read from the organization's rate limit listing, where it is the entry's `id`, or from the workspace's listing, where the entry names it directly. An ID found in one organization shouldn't be carried to another, because organizations have different IDs; look it up again in each. The value goes into the `rate_limit_id` position of the Admin API request `POST /v1/organizations/workspaces/{workspace_id}/rate_limits/{rate_limit_id}`.